**The cost-plausibility screen is one-sided**

The cost-plausibility screen, which selects the Claude model tiers for a model × effort cost search, is one-sided by design: when in doubt, the tier stays in the grid. Including a tier by mistake is cheap, because the entry probe is that tier's cheapest cell and a fail prunes a whole column. Excluding a tier by mistake is silent. Only the on-fail extension trigger, the rule that probes a tier held above the grid, can catch such an error.